Annotating tournament games is the job of a chess club's agent. It needs a Python library, an outside tool server holding member ratings, and an opening-theory website. The developer hopes that two switches will cover all three.

They cover two. In a Claude Managed Agents environment with `limited` (deny-by-default) networking, `allow_package_managers` opens package registries such as PyPI and npm. `allow_mcp_servers` opens the MCP server endpoints configured for the agent. Each flag is `false` by default, so it must be set explicitly. Neither one gives `web_search` or `web_fetch` any host, so the website needs its own entry:

```json
{
  "networking": {
    "type": "limited",
    "allow_package_managers": true,
    "allow_mcp_servers": true,
    "allowed_hosts": ["openings.example.com"]
  }
}
```

The site should also appear in the web tool's `allowed_domains`. The `allowed_hosts` entry opens it to the sandbox as well.